A Claude Code routine rests on three kinds of decisions, according to the abstract of the Code with Claude session on proactive agent workflows: trigger, context, and steering. Routines are the feature that the abstract says turns Claude Code into a proactive teammate able to read a repo and open a pull request on its own initiative. The abstract presents these three decisions as lying behind any routine, and it promises that attendees will learn them during the session.